The Files API, which stores uploaded documents on the Anthropic API for repeated use, would integrate with the code execution tool, Anthropic said on May 22, 2025. The code execution tool lets Claude run Python in a sandbox. Through the planned integration, Claude would access and process uploaded files directly during code execution and produce files such as charts and graphs as part of its response. Both were beta features announced for use with Claude Opus 4 and Sonnet 4.